An Enterprise Admin API key for the Claude Enterprise project tag endpoints (beta) comes from the primary owner, who creates it in claude.ai within the organization that holds the projects. Its scopes can't be extended afterward, so request the full set at creation. `read:project_tags` covers `GET` requests, `write:project_tags` covers `POST` requests, and `read:analytics` is needed if you plan to get project IDs from the Analytics API.